Each time a yoga studio publishes a new timetable, its PHP booking plugin opens an agent run and then makes a second request describing the newsletter to write. The maintainer would prefer a single request.

Claude Managed Agents (beta) allows that for outcomes, which give a session a goal and a rubric of scoring criteria. The session create request can carry a single `user.define_outcome` event in `initial_events`, creating the session and starting work toward the outcome in one call. The event looks like this:

```json
{
  "type": "user.define_outcome",
  "description": "Write the studio's timetable newsletter",
  "rubric": { "type": "text", "content": "- Lists every class with day and time" }
}
```

Spelling depends on the SDK. PHP and Java name the parameter `initialEvents`, so the plugin uses that form, while C# and Go name it `InitialEvents`.